One stored date decides which files a privacy policy sweep reads. Only outputs dated after the "Last policy sweep" value under `## Outputs` are scanned, unless no date exists, in which case all files are read as a first sweep. When nothing new has arrived, the message is: "No new outputs since [last sweep date]. Policy appears current with recent practice. Next scheduled sweep: [date]." Once a sweep completes, today's date is written to `~/.claude/plugins/config/claude-for-legal/privacy-legal/CLAUDE.md`. This is the sweep mode of policy-monitor, a skill in the privacy-legal plugin of Anthropic's claude-for-legal GitHub repository.